A contractor building a recording tool for a city council has a signed token in hand and needs to give it to Zoom from his Windows program. The Zoom plugin's example, in Anthropic's knowledge-work-plugins repository, shows the calls for the Zoom Windows Meeting SDK. It calls `CreateAuthService(&g_authService)` to obtain an `IAuthService` pointer, registers its listener with `SetEvent`, and checks that the JWT (JSON Web Token), held as a `std::wstring`, is not empty. It then places the token in an `AuthContext` and calls `SDKAuth`. Each call's result is checked against `SDKERR_SUCCESS`. In outline, with those checks and the empty-token check removed:

```cpp
SDKError err = CreateAuthService(&g_authService);
err = g_authService->SetEvent(new MyAuthListener());

AuthContext authContext;
authContext.jwt_token = jwt_token.c_str();
err = g_authService->SDKAuth(authContext);
```

`MyAuthListener` is the example's class deriving from `IAuthServiceEvent`, which later receives the authentication result.